A lab technician couldn't use the package repository, so she installed Claude Desktop on her x64 Ubuntu workstation from the downloaded file `claude-desktop_amd64.deb`. Now she wants Claude to run commands that reorganize instrument exports on that machine.

Claude Cowork handles that kind of multi-step job, and it runs code on the computer inside an isolated virtual machine. On Linux (beta), this virtualization needs QEMU and supporting packages. An install from Anthropic's apt repository includes them automatically, but after a direct .deb install on x64 she adds them herself:

```
sudo apt install qemu-system-x86 ovmf virtiofsd
```

These package names are for x64, and arm64 machines use a different set. She also needs hardware virtualization (KVM) enabled and her account in the KVM group. Virtualization is only for local commands, since unified Claude runs tasks in the cloud. Cowork requires a Pro, Max, Ultra, Team or Enterprise plan.